**Bash tool state: directory, variables, files**

A bash tool session in the Claude API (tool version `bash_20250124`) is the one bash process that an application keeps running to execute the commands Claude requests. Three kinds of state survive from one command to the next within that session:

- the working directory, including any change a command made to it
- environment variables that were set
- files that a command created

All three persist for the same reason: each command runs inside the same live process that handled the previous one.